**Downloading the wrong architecture of Claude Desktop for Linux**

An `amd64` package on an `arm64` machine, or the reverse, won't install. With the Claude desktop app on Linux, which is in beta, this mismatch can happen when the `.deb` was downloaded as a file. Two fixes exist: run `dpkg --print-architecture` and fetch the `.deb` that matches, or let Anthropic's apt repository choose the right package. The sign of this mistake is an unmet dependencies error from apt in which all missing dependencies read `not installable` and carry an `:amd64` or `:arm64` suffix.